**Who handles the token and certificates for an MCP tunnel?**

Either you or a container does the credential work when deploying Claude Platform MCP tunnels (research preview) with Docker Compose. Doing it yourself means copying the token, creating certificates and registering the CA in the Claude Console. Choose that route for local development and testing, or when **Set up programmatic access** was left off. Otherwise a one-off container writes the domain, token and certificates into the `data/` directory for you. That path needs an OIDC identity provider on the host, and the container is the compose service named `setup`.